Kwame is a mobile developer who wrote his release checklist into a loose Markdown note and hoped Claude Code would start following it. Nothing changed, and he has no idea whether Claude Code has even seen the note.

What he needs is a Claude Code skill, which is guidance that Claude Code reads automatically when a request matches it. A skill is written in a file named SKILL.md, and that file needs valid frontmatter, the block of settings at the top of the file. Kwame's checklist belongs in such a file instead of in the loose note. The Claude Academy course "Introduction to agent skills" teaches both steps that he is missing: creating a skill from scratch with valid SKILL.md frontmatter, and then verifying that the skill loads.